**Surely Anthropic needs the actual token to debug why my Claude Tag federated connection was refused? I captured one and was about to attach it.**

Don't attach it. Never send a token itself when you report a problem with Claude Tag's federated agent access, whether the connection is a gateway, an AWS role, a Google Cloud identity, or an authorization server.

Anthropic can investigate without it. Its logs record why a token was refused or not issued, and two details are enough to find the entry: the time of the request and the connection's name. Give your Anthropic account team the time with its time zone and the name where the error shows one, plus your organization name, the channel, the error text with its HTTP status, and the matching record from your own logs.